**Q: I tuned my per-turn output limit on Claude Fable 5.1. Does Claude Fable 5.2 write longer agent turns?**

Long turns were more frequent with Fable 5.2, though still rare. In Anthropic's repository-task runs with a 128,000-token output cap, 1.7% of Claude Fable 5.2 turns (303 of 17,750) exceeded 16,384 tokens, compared with 0.46% for Claude Fable 5.1 and 0.56% for Claude Opus 5.5.

Above 64,000 tokens, Fable 5.2 had 7 turns and Fable 5.1 had 2 of 14,331, with one Fable 5.1 turn reaching the 128,000 cap. Opus 5.5 had none above 64,000, and its longest turn was about 61,000 tokens. The Fable 5.2 counts include turns from attempts that were canceled and run again.